**Q: To make grading fair, I paste the failing test name and the file path into each bug-fix task for our Claude API coding agent. A reviewer objected. What's the harm?**

Those details are the investigation. In a case that asks an agent to diagnose or fix something, supplying the relevant log line, the failing test's name or the file means the search is finished before the agent starts. The score then shows whether the model can read a hint, and says little about whether it can find one. Your reviewer is right if locating the fault is part of the agent's job. Rewrite the prompts around the symptom a user would plausibly report, and let the agent retrieve the test, file and logs.